**README: the PHP newsletter drafter on Amazon Bedrock**

**What it does.** This script asks Claude Opus 4.6 for draft text through Bedrock's `bedrock-runtime` endpoint, using Anthropic's PHP SDK.

**Authentication.** The script uses a bearer token, which lets a team reach Bedrock without managing AWS credentials, IAM roles or account-level permissions. `withApiKey` takes two positional arguments, with the token in first place and the region in second.

```php
<?php

use Anthropic\Bedrock;

$client = Bedrock\Client::withApiKey('your-bearer-token', 'us-west-2');

$message = $client->messages->create(
    maxTokens: 1024,
    messages: [
        ['role' => 'user', 'content' => 'Hello!']
    ],
    model: 'us.anthropic.claude-opus-4-6-v1',
);
echo $message->content[0]->text;
```

**SDK version.** Keep the pinned version. The latest SDK defaults to API version `2026-10-21`, which models numbered 4.6 or lower don't support on Bedrock, and requests that send it can come back with a 400 error.

**Logging.** Bedrock's invocation logging service captures the prompts and completions for this script. AWS gains no access to that content when the service is on, and Anthropic gains none either. The project follows Anthropic's recommendation of a rolling log that spans 30 days or more, which supports reviewing activity and investigating potential misuse.

**Known limits of the endpoint**

- Drafts can't be submitted through Message Batches, because `bedrock-runtime` doesn't offer that endpoint. The script sends Messages API requests instead.
- The Usage and Cost, Models, Admin and Compliance API endpoints are unsupported, so contributors shouldn't add calls to them.
- Rebuilding the drafter on Claude Managed Agents isn't possible while it stays on `bedrock-runtime`.